Marisol runs a small pottery studio, and she has just been invited to spend some time answering Anthropic's questions about how she uses AI in her business. Before agreeing, she wants to know which privacy document covers what she says.

The one written for her situation is the Supplemental Anthropic Interviewer Privacy Policy. It applies when a person participates in Anthropic research studies, surveys, or interviews, and Anthropic Interviewer is one example of these. Participation is what triggers it, so it covers Marisol if she takes part, whether the research is an interview, a survey or a study. She should read it together with the Anthropic Privacy Policy, which it supplements.